Whether a newcomer can open a pull request in the Model Context Protocol (MCP) project depends on the repository. For most repositories the answer is in that repository's contributing guide, since each one decides its own rules. The MCP specification repository has a fixed answer: opening a pull request there is a privilege of the Member role on the Contributor Ladder.